**What "Choosing the right model" asks a developer to weigh**

The guide titled "Choosing the right model" frames the pick of a Claude model around capabilities, speed, and cost, and it covers how to weigh the three. The lineup differs on these points: Claude Opus 5.6 has moderate comparative latency at $4 input and $20 output per million tokens, while Claude Sonnet 5.6 is rated fast at $2 and $10. The guide's address is https://platform.claude.com/docs/en/about-claude/models/choosing-a-model.